**A candidate who changed her mind**

A recruiting coordinator at a publishing house arranged for a new editor to be asked to join the company's Claude workspace before her first day. A week later the editor declined the job, and the coordinator asked IT whether the offer of access could be taken back.

IT can withdraw it. The Admin API for Claude Enterprise can both send invites to the organization and withdraw them. This is part of the user management beta announced on July 14, 2026, which is available to every Claude Enterprise organization.

The IT team can send an invite from its own systems when someone is hired and withdraw that invite if plans change. Requests for invites need no beta header, which sets them apart from requests for groups and custom roles in the same beta.